**We use SSO locally, GitHub Actions in CI and ECS in production. What AWS credential sources are there for SigV4 with Claude Platform on AWS?**

SigV4 (AWS Signature Version 4 request signing) uses AWS credentials configured by a method your Anthropic SDK supports. The AWS default credential provider chain includes sources for all three of your environments:

- Environment variables: `AWS_ACCESS_KEY_ID`, `AWS_SECRET_ACCESS_KEY`, `AWS_SESSION_TOKEN`
- The shared credentials file, `~/.aws/credentials`
- The shared config file, `~/.aws/config`, including SSO and `credential_process`
- Web identity (`AWS_WEB_IDENTITY_TOKEN_FILE` and `AWS_ROLE_ARN`), for IRSA and GitHub Actions
- ECS container credentials
- The EC2 instance metadata service (IMDS)

To verify that your credentials work, run:

```bash
aws sts get-caller-identity
```